Messages from early in a Claude API conversation can fall outside the check that binds replayed reasoning to its history on models with preserved thinking, such as Claude Sonnet 5.5. This happens when the API has compacted the conversation itself: comparison of `messages` begins again from that point, and where it has happened several times the most recent point governs. The marker is the threshold compaction block. If the Python script `prefix_diff.py` started its comparison from one, its output notes that.